Tasked with bringing his company's four Claude organizations under one console by Friday, a systems administrator at a construction group is tempted to start right away and fix names later. He should settle the names first. Setup of Claude Enterprise centralized management can't be undone, and Anthropic advises identifying the parent organization admins before starting. The parent organization represents the company across its Claude Enterprise and Claude Platform organizations. To begin, an admin of any organization under the parent goes to admin.claude.com and proposes the parent organization admins. Admins of the other organizations then review and approve the proposal, and the last approval completes setup. Centralized management was announced as generally available on November 5, 2026.